A bootcamp instructor uses Claude inside VS Code and has been selecting chat messages one by one to paste into lesson notes. He also wants Claude to outline an approach before editing, and he wants to see how many tokens his add-on instructions take up.

Three typed commands, added to the VS Code extension in Claude Code 2.1.280 (September 22, 2026), cover these needs. `/export` copies or saves the conversation as plain text, which replaces his manual copying. `/plan` switches to plan mode, sends a first planning prompt, or shows the session's plan. `/skills` opens the Slash commands dialog, where that release added each skill's source, token estimate and on/off state. Clicking changes a skill's state, so he can compare the estimates and switch off skills he doesn't need.